A journalist covering consumer technology is writing about assistants that retain what people tell them. His concern is that such an assistant might grow too agreeable or echo an unhealthy habit back, and he wants to know what Anthropic checked before individuals got the feature.

Anthropic says that before expanding Claude's memory to Pro and Max plans, announced on October 23, 2025, it ran "extensive safety testing across sensitive wellbeing-related topics and edge cases." The questions included whether memory could reinforce harmful patterns in conversations, lead to over-accommodation, or enable attempts to bypass its safeguards. By the company's account, the testing identified areas where Claude's responses needed refinement, and it made targeted adjustments to how memory functions. Anthropic credits these iterations with helping it build the feature so that Claude provides helpful and safe responses. The journalist should attribute these statements to Anthropic.